A Claude Code hook script, such as a release gate that allows, asks about, or denies calls to MCP `release` tools, runs with the environment of the session that starts it. An engineer who changes that environment can still change the script's answer, and the change can go as far as allowing a production release. This limit applies even when the gate is registered in managed settings that the engineer's own settings can't switch off.